**Upgrading a first-block-only loop to parallel tool calls**

Moving a Python Claude agent from one tool request per response to many involves two changes in Anthropic's calendar-agent examples. The code that grabbed only the first `tool_use` block gives way to a `for` loop over every such block in `response.content`. The requests also lose an argument that the first-block-only loop had sent each time: `tool_choice={"type": "auto", "disable_parallel_tool_use": True}`. The parallel version sends no `tool_choice` at all.

```python
# Parallel version: tool_choice is omitted
response = client.messages.create(
    model="claude-opus-5-6",
    max_tokens=1024,
    tools=tools,
    messages=messages,
)
```